# How to set up the Archil EDGAR demo by hand

The Archil EDGAR demo in the GitHub repository anthropics/claude-quickstarts (`managed-agents/self-hosted-sandboxes/archil/`) runs analyst agents against SEC filing data stored on an Archil disk.

**1. Install the tools.** You need Python 3.10+, `jq`, and version 2.0 or later of the `ant` CLI (`brew install anthropics/tap/ant`), signed in with `ant auth login`. The Archil SDK comes from `requirements.txt`.

**2. Collect three things from the Archil console:** a disk and its `dsk-...` ID, an API key from the API keys page, and a Disk Token from the disk's page.

**3. Run these commands from the demo directory.**

```sh
pip install -r requirements.txt
ant apply .
cp .env.example .env
# edit .env, then:
set -a; . ./.env; set +a
python seed.py
./start.sh
```

`ant apply` reads the agent from `agents/edgar-analyst.md` and the environment from `environments/self-hosted.yaml`, shows its plan, and creates both after you approve. The agent file's frontmatter is its configuration and its prose is the system prompt describing the tables. It pins `tools: [{type: agent_toolset_20260401}]`, the toolset that `ant beta:worker run` serves.

In `.env`, fill in `ANTHROPIC_ENVIRONMENT_KEY` (Console -> Environments -> Keys), `ARCHIL_API_KEY`, `ARCHIL_REGION`, `ARCHIL_DISK`, `ARCHIL_MOUNT_TOKEN` and `SEC_USER_AGENT`. The last one is needed because the SEC requires a `User-Agent` naming you on every download.

**4. Allow time for seeding.** `seed.py` uses one sandbox with an exclusive mount. A full load, including the bulk indexes `submissions.zip` (5 GB) and `companyfacts.zip` (18 GB), puts about 70 GB on the disk in an hour or two. `EDGAR_FROM=2021q1` limits the quarterly series to five years, and a re-run fetches only the missing quarters.

As an alternative to the manual commands, run `claude "help me set up and run this Archil EDGAR demo"` in the same directory.